**Hi! Total beginner here. I recorded a bunch of brief back-and-forths with Claude Fable 5.1 and can't find one `thinking` block. Is my logger buggy?**

Possibly not. With adaptive thinking, a Claude model may answer a short turn without producing any `thinking` block, and Claude Fable 5.1 often does so at its default effort. A set of brief exchanges can therefore hold no thinking anywhere. That matters if you're testing preserved thinking, the Claude API check that matches replayed thinking blocks against the conversation that produced them: with no blocks to replay, your test reports zero breaks without examining anything. Count the `thinking` blocks in the captured assistant turns before you replay; `drop_block_probe.py --dry-run` prints how many it will send.